With thirty finished images scattered in a working folder, an analyst has to hand everything to the next stage without losing a file or leaving the recipient guessing what each one shows.

The final step of Task 4 (Chart Generation) in the initiating-coverage skill, part of Anthropic's anthropics/financial-services repository, is to package the work. All chart files go into one zip file together with `chart_index.txt`, a text file that lists all charts with descriptions and categories. The archive name combines company and date:

```
[Company]_Charts_[Date].zip
├── chart_01_stock_price_performance.png
├── ... (all 25-35 chart files)
└── chart_index.txt
```

The example given for the name is `Tesla_Charts_2024-10-28.zip`. Packaging every chart with the index is one of the task's success criteria, and Task 5 (Report Assembly) later extracts the charts from this zip file.